Each session of the Guest Lecture Series: Leadership in Engineering, a webinar series on claude.com, covers three things. The first is lessons from leaders who are running large engineering teams today. The second is a set of clear learning objectives that attendees can evaluate, apply or debate. The third is open discussion and Q&A with the speaker.